**One server asks for a password and another never does**

Sofia, a site reliability engineer, uses Claude Desktop on a Windows laptop where IT has named Git for Windows' `ssh.exe` as the client. One server shows a password dialog. Another, reached through a gateway, shows none.

With an OpenSSH client that isn't Microsoft's, Claude Desktop asks for a password, a one-time code or a key passphrase only on a direct connection. A connection is direct if the SSH configuration has no `Match exec` line and gives the host none of these:

- a jump host
- `ProxyCommand`
- `KnownHostsCommand`
- `PKCS11Provider`
- `SecurityKeyProvider`

Prompts also need a working `ssh-keygen.exe` beside the client. Sofia's gateway is a jump host, so that connection isn't direct, and only an SSH key that needs nothing typed signs in to it.